Work that began in a Claude Code cloud session does not have to stay in the cloud. To pick it up on your own computer, teleport it. From the shell, launch Claude Code with the `--teleport` flag, as in `claude --teleport`. If you already have a session open, type `/teleport` there. Either form carries the cloud session on locally, so you can change between cloud and local contexts.